Before launching a research agent for a university library, a developer wants to estimate how much data each catalog search could leave on the team's own infrastructure. Some searches return a few records, and others return long full-text excerpts.

The agent runs on self-hosted Claude Managed Agents and searches the catalog through a Model Context Protocol (MCP) server, which supplies tools for working in outside systems. The figure to plan around is 8 MiB: the self-hosted server stores up to 8 MiB of an MCP tool result. A response over 8 MiB is refused, and the model reads an error in place of the result.

For a worst-case estimate, the developer can count 8 MiB for each catalog call. If that is more than the library wants to keep, lowering `mcp.max_result_bytes` in the MCP server settings makes the server store less.